**"Probably ten minutes" is not a planning figure**

Asked how long a pass over the eval takes, a developer working on a Claude API app might offer a number from intuition. Planning an eval hill-climb, where the eval is rerun after each change, calls for evidence instead. Launch a real run, note the elapsed time end-to-end, and scale from what was observed. The result is the measured wall-clock time of the pass.